**Q: Two snags setting up Binder Gauntlet on Kubernetes: first `ImagePullBackOff`, and once I got past that, permission denied under `/work`. Any pointers for next time?**

Both are in the troubleshooting table of the Binder Gauntlet cluster guide (anthropics/life-sciences).

`ErrImagePull` or `ImagePullBackOff` likely means the image name is wrong or the namespace cannot read your registry. Check the image line in `TOOLS.md`, and add `imagePullSecrets` to both manifests. The guide's two example manifests are `workspace.example.yaml` and `gpu-job.example.yaml`.

Permission denied when writing under `/work`, the mount point of the work volume, likely means the image runs as a non-root user while the fresh volume is owned by root. Set `securityContext.fsGroup` to the image user's group, again in both manifests.